Beatrice is the only person at her engineering company who can change company-wide Claude sign-in settings, and she is about to go on leave for a month. She wants a colleague to cover.

Her company uses centralized management, in beta on Enterprise plans, and she is a parent organization owner. In the console at admin.claude.com, the Admin roles page lists the people who administer the parent organization. She selects "Add admin" to give her colleague a parent role.

There are two such roles. An owner can do everything at the parent level, including choosing who holds the owner and admin roles. An admin can do everything except that. Neither role adds the colleague to a child organization or lets them sign in to it.